# Questions and Answers: supplier-quote-request in Chain 5

**What starts this skill?**
The `supplier-quote-request` skill, part of the Claude for Manufacturing plugin, closes Chain 5, which runs from a supplier-caused escape to an alternate source. Its trigger there is `root-cause-capa`, which lets a quality finding begin a sourcing action. A quote needing an outside process or bought-in item priced can also start it, and in that case the awarded bid returns to `quote-build`.

**Which failure was it built to prevent?**
It exists to prevent a mismatch between the drawing revision in the library and the ERP from reaching suppliers, and it treats that mismatch as a hard stop.

**Does a part without a drawing get blocked too?**
No. For a commodity or catalogue item with no drawing, Claude is told to issue a specification-based request instead.

**What happens with ITAR or export-controlled data?**
A blocking gate applies before the request-for-quote (RFQ) package is assembled. The matter goes to its owner, and Claude is instructed not to judge supplier eligibility.

**What if only one qualified supplier exists?**
That is the finding, and it is flagged loudly. If the sole qualified source is the implicated supplier, the skill calls it the most serious form of single-source risk and says so before presenting the package.

**How is the skill measured?**
It has two metrics: buyer hours per sourcing event, and time from sourcing trigger to RFQ issued. The second forms the second segment of Chain 5's escape-to-RFQ metric. The skill stores `rfq_issued_at` in its own sourcing record once the buyer reports that the package went out, and leaves the inbound flag untouched.

**Does it speed up requalification?**
The skill does not claim so, because samples, first article and PPAP take what they take.